Building infrastructure and a safety net around a model and its harness, instead of tweaking the model, is one customer's systematic way of deploying frontier AI. For the safety of the model itself, that customer counts on Anthropic's red teaming and other work being sufficient, and it makes no attempt to produce the safest model on its own. Vladislav Tankov laid out this division of labor in an August 2026 Anthropic interview on Claude Fable 5, speaking as CTO of JetBrains.